Concurrency is not an option when a Claude API turn holds multiple member calls of the browser use tool or the computer use tool. The application works through them in the listed order and stops as soon as one fails. For the calls left unexecuted, it does not write its own explanation: each of the two tools specifies the precise text to return. A turn of this kind is known as a batch action.